**A colleague told me generative AI use among general counsel roughly doubled in a single year. Is that right?**

Yes, going by the 2026 FTI Consulting / Relativity General Counsel Report. It found that 87% of general counsel reported generative AI use within their teams, compared with 44% the prior year, so the share came close to doubling. The figure measures general counsel who say that their teams use the technology, which is a count of respondents reporting team use. Anthropic cites the finding in the foreword of its guide "Claude for the legal industry", but the numbers come from the FTI Consulting / Relativity research.